`anthropic.__version__` holds the installed version of the `anthropic` Python SDK, and printing it next to an `httpx2` import makes a quick environment check for 1.x. `httpx2` is the maintained fork of `httpx` that 1.x uses as its HTTP layer.

```bash
python -c "import anthropic, httpx2; print(anthropic.__version__)"
```

The check applies when 1.x is installed in the environment: both packages are imported and the SDK version is printed.